An executive assistant, Yuki, types only a project's nickname into her company's cross-app search. The phrase doesn't ask about a decision, a status, a document, a person or a policy.

For cases where the query type is unclear, the source-management skill in Anthropic's Enterprise Search plugin gives Claude a default priority for general queries. Chat is first, because it has the highest volume and is the most real-time. Email is second, for formal communications. Cloud storage comes third with documents and files, followed by the wiki or knowledge base with structured knowledge, then the task tracker with work items. The CRM, which holds customer data, is last. Like the skill's other priority orders, this one is meant to weight results and not to skip sources, so a CRM record matching Yuki's nickname is not excluded by ranking sixth.